**Three reply rules in breakdown-to-next-report**

The breakdown-to-next-report skill, from the Claude for Manufacturing plugin, gives Claude three handling rules that all point to `../../shared/replies.md`. First, a record handed to another skill is saved and summarised, never pasted as raw YAML. Second, memory blocks are written where the plant's memory lives. Third, the name on an approval is asked for and never taken from the account. The record this skill hands on is the downtime record passed from `breakdown-diagnosis` to `daily-production-report`.